A front-end developer building a seating-chart widget has drafted code that tries to work out which AI client loaded the page, so that it can choose how to talk to that client. She wonders how many clients she will have to special-case.

Her widget is an MCP App, interactive UI that an MCP server renders inside a Claude conversation, and the MCP Apps SDK does this detection itself. In the app, she calls `App.connect()` and passes no transport argument. The SDK then detects the host and picks the transport. This is the app-side part of running one codebase in Claude and in other hosts that support MCP Apps. The server-side part is registering tools with `registerAppTool()` and resources with `registerAppResource()`, which generate each host's metadata.